Support tickets at a science-fair project helper keep asking, "Why was my question turned down?" The developer has been guessing the reason from the student's wording and replying with a hand-picked explanation.

The Claude API supplies something firmer: a refusal has a refusal category, which takes one of several values. For each value, the Refusal categories reference defines three things: what the value covers, which models return it, and how to handle it. The developer can replace the guesswork with a branch per value. She checks which values the app's model returns, uses what each value covers to write the message that students see, and follows the handling given for that value.